One cache marker can be enough in a Claude API request; there is no need to tag every reusable block. Put a single `cache_control` breakpoint after the last piece of static content, and the system locates the longest matching prefix that some earlier request has stored, checking up to 20 positions per breakpoint. The mechanism in prompt caching that performs this search is called automatic prefix checking.